**`Not logged in · Please run /login`**

This Claude Code error means no valid credential is available for the session:

```text
Not logged in · Please run /login
```

Run `/login` to authenticate with your Claude subscription or Console account. If you expected an environment variable to authenticate you, confirm that `ANTHROPIC_API_KEY` is set and exported in the shell where you launched `claude`.